**I thought `system/init` was always the first line of Claude Code's `stream-json` output, but my parser got something else. Is that a bug?**

No. In a non-interactive `claude -p` run, `system/init`, the event that reports session metadata, comes first only when no startup events precede it. Two kinds can arrive earlier:

- `plugin_install` events, emitted when `CLAUDE_CODE_SYNC_PLUGIN_INSTALL` is set.
- `hook_started`, `hook_progress`, and `hook_response` events, emitted while a configured `SessionStart` or `Setup` hook runs. Claude Code streams these as the hook produces them.

If you set that variable or configured either hook, expect those events ahead of `system/init`, and let your parser read past them until the metadata event arrives.